A language-tutoring app holds long chats with each learner, and its developer wants to know, turn by turn, whether a request still matches the one before it. Cache diagnostics on the Claude API does this comparison. It supports prompt caching, which only helps when the beginning of a prompt is byte-for-byte identical to a recent request.

The conversation loop has to pass one value along. Every request includes a `diagnostics` object whose `previous_message_id` holds the `id` of the latest response. The first turn has nothing to point at, so it sends `null` (`None` in Python), which opts in. Turn two sends the `id` from turn one, turn three sends the `id` from turn two, and so on.

```python
diagnostics={"previous_message_id": None}   # first turn
diagnostics={"previous_message_id": r1.id}  # second turn; r1 is the first response
```

The API stores a fingerprint only for requests that carry the object, so no turn should skip it.